Selection-pass savings are the cost reductions read from runs made while a Claude cost search is still choosing its winner, and the cheapest such pass flatters the result. In the measured frontier-hard program, that single pass showed -50% against the same model's high effort setting and -48% against the old-model baseline. Means over fresh runs of the winner gave -46% and -43% on those two comparisons. All four figures came from the eval harness's token ledger. The fresh-run means belong in the report, never the favorable end of a spread.